# Giving Claude a role or goal in a request

When an application wants Claude to take on a role, such as a code reviewer, or to work toward a stated goal, those instructions belong in a system prompt. In the Claude API the system prompt can be written as one string or as an array of text blocks, and it sits at the top level of the request body alongside `messages`. The parameter's name is `system`, and the beta token-counting endpoint `POST /v1/messages/count_tokens` accepts it as an optional field.

```json
{"system": "You review code for bugs."}
```